# Briefing for reviewers of `anthropic_federation_rule` changes

This briefing covers three points that come up when reviewing configuration for `anthropic_federation_rule`, a resource of the Anthropic Terraform provider, which is in public beta. A federation rule evaluates match conditions against a verified JWT from an external OIDC identity and mints an OAuth access token for its target, currently always a service account.

**What makes a `match.condition` acceptable?** The attribute is a String containing a CEL expression over the token's claims, intended for logic that the structural fields of `match` are unable to express. Three constraints apply. The result has to be a boolean, `claims` is the only variable that the expression may reference, and a constant-true expression such as `true` is refused with a 400 response.

**Can `service_account_name` select or rename the target account?** It cannot. The attribute `target.service_account.service_account_name` is read-only and is ignored on writes. It is a String that shows the display name the service account had at read time. The ID of the account to mint tokens for belongs in `service_account_id`.

**What if the rule already exists outside Terraform?** The resource supports import by the rule's ID through the `terraform import` command. The documented form is:

```shell
terraform import anthropic_federation_rule.example_federation_rule '<federation_rule_id>'
```

Here `anthropic_federation_rule.example_federation_rule` is the address of the resource in the configuration, and the quoted placeholder is replaced with the ID of the federation rule being imported.